A cycling club's app answers members' questions about bike repair. Its volunteer developer, Gareth, tried adding "only use these three websites" to every prompt, and he would also like to cap how often the app looks things up.

Claude for Foundation Models, the beta Swift package for the OS 27 betas, has settings for both. Its `.webSearch` and `.webFetch` server-side tools, which run on Anthropic's infrastructure, accept a `domains:` filter and an optional `maxUses`. The filter takes one of three values: `.unrestricted`, which is the default, `.allowing([...])`, or `.blocking([...])`. Gareth would put his three sites in `.allowing([...])`; to exclude a few sites instead, he would list them in `.blocking([...])`. The cap looks like this, with `auth` as his credential mode:

```swift
let model = ClaudeLanguageModel(
  name: .sonnet5,
  auth: auth,
  serverTools: [.webSearch(maxUses: 5)]
)
```

With no `domains:` argument, as here, the search is unrestricted.